**How to check a code and explore around it with the SNOMED CT Terminology connector**

The SNOMED CT Terminology connector for Claude supports a sequence of checks on SNOMED CT, the clinical terminology. The steps below pair each capability with the tool whose name matches it. Together they use all seven tools that carry the `snomed_` prefix.

1. **Find the concept.** Ask Claude to look it up by code or by name. The matching tool name is `snomed_lookup`.
2. **Validate the code.** The connector can confirm that a code exists and that it is active, which corresponds to `snomed_validate_code`.
3. **Move up the hierarchy.** Request the concept's ancestors, as in `snomed_get_ancestors`.
4. **Move down the hierarchy.** Children and descendants have separate tools, `snomed_get_children` and `snomed_get_descendants`.
5. **Compare two concepts.** A subsumption test asks whether one concept falls under another, and the tool named for it is `snomed_subsumes`.
6. **Expand a value set.** The connector expands value sets using Expression Constraint Language, abbreviated ECL, and the tool named for expansion is `snomed_expand`.

None of these steps changes anything in SNOMED CT. Every tool in the connector is read-only, and the connector never modifies terminology data. If step 2 shows that a code is not active, Claude can report that result, but the connector offers no way to alter the code's status.